Cache reads standing where cache writes would otherwise be, on the fallback attempt's `usage.iterations` entry, are the sign of a credit that the Claude API applies for you under server-side fallback, its beta feature for retrying refusals on another model. An application shouldn't count on seeing it every time. It may come to zero, and turns that sticky routing served by skipping the first model get none at all. The name of this mechanism is fallback credit.